The per-installation identifier and the Entra ID sign-in are two reasons that earlier conversations can stay unlisted after an administrator restores the earlier Claude for M365 store on Windows, in a third-party platform deployment without a Claude account sign-in. The update created a new local storage with a new identifier, so conversations saved under the old per-installation identifier remain on disk without being listed. Conversations saved under Entra ID appear once Office supplies that sign-in to the add-in. An Office build without nested app authentication never supplies it.